**I'm an Organization Admin on Claude Platform. Why isn't that enough to start using our own key?**

*I expected to turn it on myself.*

The role lets you set the feature up, but it has to be turned on first. Customer-managed encryption keys (CMEK) are enabled for an eligible organization through Anthropic, so contact your Anthropic account team and ask for it. Organization Admin is the role that Claude Platform requires for the setup itself.

CMEK is optional. Organizations that adopt it create a key in their own AWS KMS, Google Cloud KMS, or Azure Key Vault, and Anthropic uses that key to encrypt certain data at rest.